**Reference card: flags, defaults and exit codes of `drop_block_probe.py`**

`drop_block_probe.py` is a Python 3 command-line script that replays captured Claude API requests to test preserved thinking. That feature ties a `thinking` block's `signature` to the conversation before it, on Claude Fable 5.2 and 5.1, Claude Mythos 5.2 and 5.1, Opus 5.5+, Sonnet 5.5+ and Claude Haiku 5.5. The input is a directory such as `captures/`, holding one conversation per file.

**Sending controls**

- No flag: the plan is displayed and the script ends.
- `--dry-run`: the capture is validated, the plan is displayed, and no request leaves the machine.
- `--yes`: required for any request to be sent.

**Replay modes**

```text
python3 shared/preserved-thinking-migration/drop_block_probe.py captures/ --yes --json probe.json
python3 shared/preserved-thinking-migration/drop_block_probe.py captures/ --yes --mode error
```

The first line is the `drop_block` replay, in which the API removes blocks that fail the check; it is the run that measures dropped blocks. The second sets `prefix_mismatch_behavior` to "error", so failing requests come back as 400s whose text can be read. Both are billed.

**Output default**

`max_tokens` is capped at 16 unless changed. The API settles the check before producing any output token, so a longer answer would add no evidence.

**Exit codes**

| Script | Code | Meaning |
|---|---|---|
| `drop_block_probe.py` | 0 | No break |
| `drop_block_probe.py` | 1 | A conversation was inconclusive |
| `drop_block_probe.py` | 2 | At least one conversation broke |
| `prefix_diff.py` (compares consecutive requests) | 1 | Any mismatch or chain break |

The probe's numbers are not ranked by severity. A CI job should react to any non-zero value from either script.